**Why some Claude API requests have no spans**

Usage totals built from OpenTelemetry spans can miss Claude API requests, so spans aren't suited to serve as a full usage record. Delivery is best effort, which means a span may not reach your observability platform. A caller can also deliberately omit the spans for a request. It does so by turning off the sampled flag in the request's `traceparent` header.